**I've run an Etsy shop for years, and tags matter a lot to me. How does the Translate Listings for Etsy plugin word them when it translates a listing, and can one listing go into several languages?**

The skill for this is `translate-listing`. According to its description in the Claude marketplace, it translates an Etsy listing with the title, the description and 13 tags written the way buyers in the target language search. One listing can go into a single language or into more than one. The skill is one of five in the Translate Listings for Etsy plugin and is meant for when a seller asks to translate a listing.